**A user has my dependency turned on in claude.ai and installed my plugin from a marketplace. Shouldn't that count?**

It doesn't. In Claude Code, a plugin enabled from a claude.ai account meets your plugin's dependency entry only when your plugin also loads from claude.ai, where it appears as `<name>@synced`. A marketplace-installed copy of your plugin can't rely on the claude.ai copy of the dependency.

For the opposite setup, write your instructions accordingly: if you tell users to turn your plugin on from claude.ai, also tell them either to turn the dependency on there or to install it from its marketplace.